The "Try speaking out loud" lesson of AI Fluency for Scientists (beta), a Claude Academy course, ends with a key takeaway about tangled problems. The habit is to talk the problem through out loud to Claude and ask it to play back what it heard. A warning comes with it: speech is messier than typing, so the user should check what Claude did with what was said.